Halfway through building a checkout flow, freelance web developer Sofia notices her Claude Code session is nearly out of room. The cart logic is done, the payment step is not, and Claude needs to remember the decisions they made together about the cart.

She has two commands that free space in the context window, the finite working memory Claude uses. For her case, `/compact` is the better choice. The rule of thumb is to use it when working on a specific feature, running up against the context limit and needing to continue. It summarizes everything so far and keeps the context relevant to the checkout feature.

`/clear` would remove everything and leave no memory of the session, including the cart decisions. Compaction can lose details too, so Sofia may have to repeat a small point after running `/compact`.